Last month a research lab's infrastructure lead turned off all the tools from a lab-equipment server while it was being rebuilt. Now he wants them back, and he plans to delete the line that disabled them and let the default take over.

Deleting the line will not do that. In the Anthropic Terraform provider's `anthropic_beta_agent` resource, `tools.mcp_toolset.default_config.enabled` is a Boolean that sets whether an MCP server's tools are enabled by default. It defaults to true if not specified. Removing it from the configuration, however, keeps the current value, so his tools would stay off. The kept value is not fixed either, because editing or moving the list entry can reset it.

To get the state he wants, he writes the value out:

```terraform
tools = [{
  mcp_toolset = {
    mcp_server_name = "equipment"
    default_config  = { enabled = true }
  }
}]
```